A self-built search index and the Claude API request have to agree on which tools exist. A custom tool search hands Claude only names, wrapped in `tool_reference` blocks, and the API expands each name using a definition from the request. If the index can surface 80 tools, all 80 need definitions there, normally marked `defer_loading: true` so they load on discovery. A reference to an undefined tool causes a 400 error. The place for those definitions is the top-level `tools` parameter.